Since AI agents were deployed, employees spent more time learning new skills according to 70% of survey respondents, the highest share for any task category. Strategic or creative work drew 66%, and building relationships with clients or colleagues drew 60%. Routine or repetitive tasks ranked last, yet 56% still said employees spent more time on them. These totals are from the chapter "The path forward" in the 2026 State of AI Agents Report on claude.com.